Four organization roles are defined for a returned invite in the Claude API although Create Invite (`POST /v1/organizations/invites`, beta) does not take them as input: `admin`, `membership_admin`, `owner`, and `primary_owner`. They join the five input roles, which are `billing`, `claude_code_user`, `developer`, `managed`, and `user`. Code that reads invites should therefore expect nine values. Together they make up `BetaOrganizationRole`, the type of the `role` field on `BetaOrganizationInvite`.